Five people contribute to the desktop agent that adjusts lighting cues for a concert venue, and new abilities land most weeks. The maintainer worries that someone will add an action and forget to put it on the needs-approval list.

That worry is justified with the beta computer toolset in the Claude Python and TypeScript SDKs. A `confirm` callable (the function that approves or refuses calls) that asks only about a listed set approves everything else, tools added later included. Failing closed inverts the list: approve just the four tools with no effect on the desktop, namely `screenshot`, `zoom`, `cursor_position`, and `wait`, and ask a person about every other tool.

```typescript
import type { BetaComputerConfirmContext } from "@anthropic-ai/sdk/helpers/beta/toolsets";

const NO_EFFECT = new Set(["screenshot", "zoom", "cursor_position", "wait"]);

async function confirm(ctx: BetaComputerConfirmContext): Promise<boolean> {
  if (NO_EFFECT.has(ctx.member)) {
    return true;
  }
  return askUser(`Allow "${ctx.member}"?`); // askUser is the team's own function
}
```